**Which models can take `inference_geo` on the Anthropic-managed Google Cloud offering?**

On Claude Models on Google Cloud (Anthropic managed), data residency is offered through the Messages API, where `inference_geo` sets the geography for model inference. The supported models are Claude Fable 5.2, 5.1 and 5; Claude Mythos 5.2, 5.1 and 5; Claude Opus 5.6, 5.5, 5, 4.8, 4.7 and 4.6; Claude Sonnet 5.6, 5.5, 5 and 4.6; and Claude Haiku 5.5.

Compared with the first-party Claude API, the only model absent is Claude Mythos Preview. This list concerns the Anthropic-managed platform specifically. Claude Models on Google Cloud (Google managed) is a separate, partner-operated platform with its own regional pricing.